**Preparing a support request about a persistent refusal**

Support is the place to turn once a Claude API request has been reworded and Claude still declines it. The message to [support](https://support.claude.com/en/articles/9015913-how-to-get-support) should carry the request ID. To see for themselves which model served the call and which category the refusal fell under, developers can open the request's span, where both values are recorded. Spans come from API tracing on Claude Platform.